**Why did my agent's summary step produce nothing?**

*I run a research agent on Claude Opus 5.6 with several `tools`, in Python. Automatic summarizing usually works, but now and then there's no summary text at all. Is my code broken?*

Probably not. Threshold compaction (beta, Messages API), which summarizes older context at a token trigger, has a known limitation in requests that include `tools`: the request's model, Claude Opus 5.6 in your case, occasionally calls a tool during the internal summarization step instead of writing the summary. The response still holds a `compaction` block, but with `content: null`. Test for that before replacing any history:

```python
compaction_block = next(
    (block for block in response.content if block.type == "compaction"), None
)
has_summary = compaction_block is not None and compaction_block.content is not None
```

Setting `instructions` to a prompt that forbids tool calls prevents the failure, although message threads don't accept `instructions`.